A beekeeping advice app was supposed to start reasoning through hive problems last week, but its answers look as quick and shallow as before. The developer suspects the prompt and is about to rewrite it.

Two checks on the Claude API come first. Thinking is the feature that lets Claude reason through a problem before it answers, and the response shows whether that happened. Look for blocks of type `thinking` in `content`, and read `usage.output_tokens_details.thinking_tokens`. A missing block isn't always a fault: with adaptive thinking, Claude skips thinking on requests that it can answer directly.

The second check concerns the model. Read `capabilities.thinking.types` from the Models API to see which values the model accepts, and compare them with the `thinking.type` that the app sends. On some models, thinking stays off until the request sets `thinking`.